The Sentry autofix quickstart in anthropics/claude-quickstarts, which uses Claude Managed Agents to fix Sentry errors with pull requests, sets these tool requirements: `@anthropic-ai/sdk` at version 0.125.0 or later, the `jq` utility, and the `ant` CLI at version 1.34 or later. The `ant` minimum has a specific reason. Release 1.34 is the first in which `ant apply` manages vaults, and the quickstart attaches its Sentry MCP credential to sessions through a vault.